**Express, Nginx and Cloudflare Workers: Three Ways to Send the Same Two Headers**

The Zoom plugin, a partner-built Claude plugin in Anthropic's knowledge-work-plugins repository, states in its Web SDK Embedding guide that embedding a Zoom web SDK cross-origin with SharedArrayBuffer requires two response headers. They are `Cross-Origin-Opener-Policy: same-origin` (COOP) and `Cross-Origin-Embedder-Policy: require-corp` (COEP). The guide shows how to set them on three platforms, and the values are identical on each.

With Node.js and Express, the headers are set in middleware registered through `app.use`, which calls `res.setHeader` twice and then `next()`:

```javascript
app.use((req, res, next) => {
  res.setHeader('Cross-Origin-Opener-Policy', 'same-origin');
  res.setHeader('Cross-Origin-Embedder-Policy', 'require-corp');
  next();
});
```

Nginx handles the job in configuration rather than application code, with two `add_header` directives inside a `location /` block:

```nginx
location / {
  add_header Cross-Origin-Opener-Policy same-origin;
  add_header Cross-Origin-Embedder-Policy require-corp;
}
```

The Cloudflare Workers version has more steps. The worker listens for the `fetch` event, fetches the original request, copies the result with `new Response(response.body, response)`, sets both headers on the copy with `headers.set`, and returns the copy:

```javascript
addEventListener('fetch', event => {
  event.respondWith(handleRequest(event.request));
});

async function handleRequest(request) {
  const response = await fetch(request);
  const newResponse = new Response(response.body, response);
  newResponse.headers.set('Cross-Origin-Opener-Policy', 'same-origin');
  newResponse.headers.set('Cross-Origin-Embedder-Policy', 'require-corp');
  return newResponse;
}
```

What separates the three is where the headers get attached: in Express middleware, in an Nginx location block, or on a new response object that the worker builds from the fetched one.